Run two Claude Managed Agents sessions one after the other with default settings, and the second knows nothing of what the agent learned in the first. Report formatting rules picked up in the morning session, for example, are not visible in the afternoon one. Carrying such knowledge forward requires text that lives outside any single session. The platform's object for this is the memory store, a public beta feature: a set of small text documents owned by the workspace, which a developer attaches to a session via `resources[]`.